**Worked example: checking a page with the Playwright MCP server in Claude Code**

A developer has changed a template and wants Claude to confirm that the page still renders on the local dev server. The Playwright MCP server fits: it is a Model Context Protocol server that gives Claude a browser to navigate, click and read. No account is needed. Because it runs through `npx`, Node.js 18 or later must be installed.

The developer registers it from the terminal:

```bash
claude mcp add playwright -- npx -y @playwright/mcp@latest
```

The `-y` option lets `npx` install the package without asking. Claude Code responds with a confirmation like this, followed by a `File modified:` line:

```text
Added stdio MCP server playwright with command: npx -y @playwright/mcp@latest to local config
```

That message proves the entry was saved and says nothing about whether the command runs, so the developer checks the connection:

```bash
claude mcp list
```

The first result is `✘ Failed to connect`, which can happen while `npx` is still downloading the package. After a short wait, a second run shows `✔ Connected`.

In a `claude` session, the developer tries a simple task first:

```text
Use playwright to open https://example.com and tell me the page title
```

A browser window opens, so the work is visible as it happens. Tool calls in Claude's output carry the server name `playwright` and the action, such as `browser_navigate`. The developer then points Claude at the dev server to check the changed page. Walking through a bug report step by step is another typical use.